**Worked example: from a performance change to a roadmap with Microsoft Ads Optimizer**

Suppose a retailer runs Search and Shopping campaigns on Microsoft Advertising (Bing Ads) and sees its reported conversions fall. Its marketer has added Microsoft Ads Optimizer, the Claude marketplace plugin from Automations.app. Three of the plugin's skills bear on the problem, and one possible order follows.

**First, diagnose the change.** The marketer starts with `microsoft-ads-account-audit`. According to the plugin's listing, this skill audits Microsoft Advertising accounts and diagnoses material changes in PPC (pay-per-click) performance across Search, Shopping, Performance Max and Audience campaigns. Both of the retailer's campaign types fall within that range.

**Second, examine the measurement.** The marketer also wants to know whether conversions are being recorded properly. The skill for that question is `microsoft-ads-conversion-qa`, which audits five things:

- Universal Event Tracking (UET)
- conversion goals
- Microsoft Click ID (MSCLKID)
- CAPI (Conversions API)
- offline conversion readiness

**Third, decide what to do.** With an audit in hand, the marketer turns to `microsoft-ads-action-plan`. Its input is a Microsoft Ads audit, and its output is a prioritized Bing PPC optimization roadmap. The roadmap contains evidence, owners, proposed tests and check dates. For the retailer, that means a ranked plan showing what supports the recommendations, who is responsible, which tests are suggested and when to check back.